**Handoff note: splitting a "no tools appear" report between the Owner and the operator**

A Claude Enterprise user adds a connector whose URL goes through an MCP tunnel, and the connector lists no tools. Two people have to look: someone with the Owner or Primary Owner role in claude.ai, and the operator who runs the tunnel stack (the tunnel client and the proxy) on Helm or Docker Compose. The checks follow the request's path, so they alternate between the two.

| Order | Check | Who |
| --- | --- | --- |
| 1 | The tunnel client is connected | Operator |
| 2 | The connector's organization lists the tunnel under **Tunnels** | Owner |
| 3 | The tunnel has a certificate | Owner |
| 4 | The URL's subdomain matches a route in each install | Operator |
| 5 | The URL includes the MCP server's path, such as `/mcp` | Either |

The Owner works from **Organization settings > Tunnels** (https://claude.ai/admin-settings/tunnels) and opens the tunnel's page there. A **Ready** label on that page doesn't settle check 1, because it doesn't show whether the tunnel client is connected. A **Needs certificate** label answers check 3: as long as it shows, Claude sends no requests to the tunnel.

For check 4, the operator compares the subdomain with the routes of every install. A Docker Compose install has a second place to look, since the name must also be under `servers` in `config/tunnel-client.yaml`. A request for an unknown name never gets to the proxy, and the remedy is to correct the URL or add the route.

If the page shows a **Beta** badge or **Beta token**, or lacks a **Connect tokens** section, the tunnel is a research preview tunnel, and these checks apply only on release 3.0.0 or later.